Three different typos, three identical error messages: that is what a developer of a laundromat machine-availability app has collected while getting a GitHub Actions job to call the Claude API without a stored key. She wonders whether her fixes are having any effect.

The job uses Workload Identity Federation (WIF), which trades GitHub's signed identity token for a short-lived Anthropic access token. A denied trade always looks the same from the job's side: HTTP `401`, error type `authentication_error`, and the fixed message `Authentication failed`. The response is opaque and does not reveal which check rejected the attempt.

The explanation is in the Claude Console. She opens the authentication history page at `platform.claude.com/keys/workload-identity?tab=history` and finds the entry for each attempt. In most cases the entry shows the deny reason, so she can tell her three failures apart, though some entries may not give one.